Text inside a contract may be supplied by an attacker, so a tool that reads contracts with a model has to limit the damage such text can do. One design regards all contract text as untrusted and aims to bound the blast radius through structure rather than behavior, for example with tool-less extraction sessions and a fixed tool allowlist for reader agents. Even so, its authors tell users to avoid running it on a corpus they don't trust. That design is the Claude for Healthcare contracts skill.